Between the server that wraps a Claude-powered support agent and the customer's client, the reply can travel as it is produced. A developer who has wrapped the chatbot code in an HTTP service, using Flask or FastAPI for instance, may want that live server-to-client flow so that chatting with an LLM feels fluid and responsive. The mechanism that allows this real-time streaming is Server-Sent Events, abbreviated SSE.